A spreadsheet kept by the developer of a legal-glossary lookup on the Claude API multiplies several measured speedups together and applies the product to a different Claude model that the team hopes to switch to. The projected response time looks excellent, but no request has ever run that way.

A change measured on one model is only an estimate on another. For that reason a measured latency search, which weighs many changes on an eval of the workload, lets a stack of changes count only once that exact configuration has been measured. A configuration is one mix of model, effort and thinking. To claim the number, the developer runs the stack on the new model's configuration over the same tasks, interleaved, with the baseline (the current setup) in the same pass, and reports what comes back in place of the multiplied figure.